# Briefing: Shadow Mode and Its Limits in the On-Call Kit

**Subject.** Anthropic's On-Call Kit has Claude post first-pass diagnoses of alerts. Its fictional web-shop example shows how the routines are installed, what a shadow period catches, and what it misses.

**Installation order.** In Phase 4 (Install), the handoff routine was pasted first. The alert-watch routine came next, watching `#payments-alerts` in shadow mode for two weeks, with its posts going to a separate channel, `#oncall-claude-review`. The paging routine was held back until shadow ended. Status followed the kit's default of on-demand: anyone asks in the channel.

**What shadow found.** Week 1 of the fictional run had 11 alerts, 9 helpful diagnoses and 2 misses. Both misses were webhook-lag cases in which the reference lacked a check that the humans always ran from muscle memory, namely queue-consumer restarts. A PR amended the playbook with one new row in the correlation table, carrying the provenance `seen 2×`. Week 2 had 8 alerts and 8 helpful diagnoses.

**Exit.** Shadow ended and alert-watch was repointed at the live threads. The team chose to keep paging human for another month.

**What shadow could not teach.** In month two, INC-368 was flagged stale on the evidence "checkouts flowing again, thread quiet a full day". It re-fired hours later when the processor's webhook delivery degraded while checkouts stayed healthy. The lesson went into `lessons.md` and the staleness rules of `ONCALL.md`: a healthy proxy proves only the path it measures. If the incident's specific symptom is not something the checks would surface, hold off and say why.